**Test users and spend caps on an invoiced organization's app**

The **Test users** list names the only people who can link their organizations to a Linked billing app that isn't live. It governs new apps from organizations with invoiced billing too, meaning those that Anthropic invoices for API usage and that buy no prepaid credits. Such an app begins in testing like any other, and each person who links must set a monthly spend cap of $50 USD or less. These rules belong to Claude Platform OAuth, which is in beta.